**Closing the day with a record of what landed and what slipped**

At the end of a workday, a Claude Cowork user may want a log of what got finished, a note of what fell behind, and the next morning's opening item already lined up. The Productivity plugin includes a skill that records the first two and queues tomorrow's opener. The command for that evening skill is `/update`.